The Padlet connector for Claude can read, search, and summarize the content of padlets, the collaborative boards on the Padlet platform. Its Claude marketplace listing says this includes AI analysis of four kinds of attachment: images, videos, audio, and documents. Among the tools listed for the connector is `analyze_post_attachments`.